# Five mistaken beliefs about the Claude API, corrected

**"Any credential can go in `x-api-key`."** That header takes a Developer API key and nothing else, and it exists as an optional legacy fallback. An access token travels as `Authorization: Bearer <token>`, a form that also accepts a Developer API key. A direct HTTP request that calls Claude needs `Authorization` unless `x-api-key` is set.

**"Batching is just the Messages API at the same price."** The Message Batches API (`POST /v1/messages/batches`) handles large volumes of Messages requests asynchronously, and it does so with a 50 percent cost reduction.

**"The Agents API runs the agent."** In Claude Managed Agents, the Agents API (`POST /v1/agents`, `GET /v1/agents`) defines agent configurations that are reusable and versioned. Running is the job of the Sessions API, which provides stateful agent sessions in managed cloud sandboxes through `POST /v1/sessions` and `GET /v1/sessions/{id}/events/stream`. Sandbox templates for those sessions are configured through a third API, Environments (`POST /v1/environments`, `GET /v1/environments`).

**"The Managed Agents APIs are out of beta."** The Agents, Sessions and Environments APIs are all in beta.

**"Claude is reachable only through Anthropic's own endpoint."** The first-party Claude API is one route, and cloud platforms are another. Which one suits a team depends on its infrastructure, the availability of the features it needs, its compliance requirements and its pricing preferences.